A `<technique>-document` is the per-run or per-sequence entry in the Allotrope Simple Model (ASM) hierarchy shown in the Field Classification Guide, a reference file of the instrument-data-to-allotrope skill in Anthropic's bio-research plugin. Each one holds four things: `analyst`, which records who performed the analysis, followed by a `measurement-aggregate-document`, a `processed-data-aggregate-document` and a `calculated-data-aggregate-document`.